**Q: What decides whether the Claude Code GitHub Action starts on its own or sits waiting for somebody to mention Claude?**

The `prompt` input of `anthropics/claude-code-action@v1` decides it. `prompt` is the instruction for an automated run. When you set it, Claude runs on the workflow's event without waiting for a mention:

```yaml
- uses: anthropics/claude-code-action@v1
  with:
    anthropic_api_key: ${{ secrets.ANTHROPIC_API_KEY }}
    prompt: "Generate a summary of yesterday's commits and open issues"
```

When you leave `prompt` out, the action waits for the trigger phrase to appear in a comment. That phrase comes from the `trigger_phrase` input, which defaults to `@claude`. A workflow meant to answer mentions should therefore omit `prompt`.